Developers who want to unify multiple context providers for Claude with minimal friction have one method that Anthropic calls the best. It packages skills, Model Context Protocol (MCP) servers, hooks, LSP servers and specialized subagents so that they are distributed together and are easy to consume. That package is a plugin for Claude, and it is one of the two general patterns Anthropic describes for combining skills, which teach an agent how to use tools, with MCP servers, which provide those tools.